**Some reasoning kept, some dropped, in a single request**

One request can use part of a conversation's earlier thinking and skip the rest. Suppose Claude Haiku 5.5 and then Claude Opus 5.5 took turns, and the next request goes to Claude Fable 5.1. The Opus 5.5 blocks are read and the Haiku 5.5 blocks aren't. To predict this, list every model that wrote thinking in the history and check each one against the destination. You need no platform-specific version of that check, because model switches under preserved thinking work the same way on all platforms.